The Opening Hook is the first part of a job post in the Job Post Structure Guide, a reference file of the job-post-builder skill in Anthropic's Small Business plugin. It runs 2–3 sentences and leads with the why: why the role exists, what problem it solves, or what moment the company is in. The guide labels "We are looking for an experienced marketing manager." as a bad example of an opener.